Read access to a customer-owned bucket deserves planning, because the bucket can hold readable copies of your prompts and responses. Those copies might cover requests for which no Safety Case (a record your team reviews, with details such as status and any enforcement action) ever arises. Anthropic writes them so that your team is able to read them. Enterprise Frontier Safeguards, which is in beta, names these readable copies Transcripts.